**How do I take back an allow, and will that restore the old version?**

*I allowed a blocked skill update in Claude Enterprise and regret it. I'd like to undo that and roll everyone back.*

You can undo the allow, but it isn't a rollback. In **Organization settings**, return to the skill or plugin's page where you allowed it, reached from the **Inventory** tab of **Plugins & skills** or from the **Plugins** page. Select **Revoke**, then **Remove allow**.

The result from Claude's skill and plugin security scan then takes effect again, so a version the scan blocked goes back to being blocked and members can't use it. Revoking doesn't bring back the earlier version that the update replaced.